During a routine deploy, a fitness-coaching startup shuts down its worker gracefully in the middle of a session. The member's new training goals are in the store afterward, yet an outdated workout plan that the agent had just deleted is still there too.

This matches how self-hosted workers for Claude Managed Agents (beta) treat memory stores, the lasting memory files they download into the sandbox and sync back. When a worker is stopped gracefully mid-session, it still uploads new and changed files and removes the store directories. Stopping the session's work item has the same effect.

What this teardown omits is deletions. None are sent, so a memory the agent removed locally remains in the store, unless an earlier sync had already deleted it there. The startup should expect recently deleted memories to survive such a stop, while additions and edits are still uploaded.